ToolUniverse standardizes tool use for AI scientists, the AI agents that work with researchers on hypotheses, research plans and analyses. It lets them discover and execute tools by two routes: local Python functions, and remote services served through MCP. The ToolUniverse integration for Claude comes as a desktop extension in the Claude Desktop App.